**Is there a cap on the threads that handle async responses in the Anthropic Java SDK? I assumed the pool just keeps growing.**

There is a cap. The client's default completion executor, which starts async requests, processes responses and runs callbacks chained with methods such as `thenApply`, has up to 64 threads. Once all 64 are occupied, for example by callbacks that block, additional work runs on whichever thread submits it. The blocked thread may then be the one that made the API call, or one of the HTTP client's own threads.

If your callbacks block, supply your own executor through the `completionExecutor` builder method, which is available in the latest version of the Java SDK.